**Two checks compared: tripwires and `detect-breaking-changes` in anthropic-sdk-rust**

The repository of the Anthropic SDK for Rust, anthropics/anthropic-sdk-rust, describes two different guards against change in its CLAUDE.md.

| | Tripwire tests | `detect-breaking-changes` |
|---|---|---|
| What it examines | Lists of generated variants, fields or enum values | A use of every public item of the base, hand-written items included |
| How it works | A test fails, and a build of the library never does | It compiles those uses |
| What the contributor still does | Runs `./scripts/tripwires` after changing a list | Calls out changed defaults and newly rejected inputs |

Tripwires can stay out of the build because code treats a generated member that it doesn't name like an unknown one, through `_` or `..`. The checking happens in `src/helpers/tripwires/mod.rs`, or in a `tripwire_…` test placed beside a list that is private to its module. A tripwire that an API change can trigger carries `#[ignore]` and has `tripwire` in its name or module, so it fails neither a pull request nor a branch with an early version of the API. CI runs `./scripts/tripwires` on `synced/published` and nowhere else.

The blind spot of `detect-breaking-changes` is behavior: it misses what a function does.

A separate rule covers a change that happens silently. Once a value, variant or error code gains a name, it stops matching `Unknown` or `Other`. For that reason nothing may be readable only through that arm. New information about an error arrives as a new method or as a new field of its variant, and an existing kind or variant is never split.